Signing in with a Claude Enterprise account and connecting directly to Anthropic are the two conditions under which the HIPAA configuration brings a command-line Claude Code session under an organization's Business Associate Agreement (BAA). A connection routed through a cloud provider or a gateway does not qualify. Access is a separate matter: in an organization with the configuration applied, Claude Code in the terminal is open to any member whose seat includes Claude Code.